**Is it safe to try the upgrade a second time?**

An online tutoring company's move to a newer release stopped with an error. The developer hesitates to retry, worried that running the database change twice could do harm.

For self-hosted Claude Managed Agents, the migration is safe to repeat. The migration is the database schema change that runs before the servers start. Recovery from a failed upgrade has three parts: read the logs, fix the cause that they reveal, and start the new release again.

The migration log covers the schema change, and the server log covers what follows. This company uses Docker Compose, so both come from one command in the directory that holds `docker-compose.yml`:

```bash
docker compose logs migrate cma-server
```

On Kubernetes, a timed-out `helm upgrade` calls for checking on the migration before retrying, because its Job keeps running.